A cycling club's developer has Claude Sonnet 5.6 entering race results into desktop timing software. His dispatcher looks for a tool called "computer", takes the first match and returns. It finds nothing to run.

With the computer toolset (`computer_toolset_20260801`, the GA form of computer use on the Claude API), the action is the `name` of each `tool_use` block: `screenshot`, `left_click`, `type`, `zoom` or another member tool. The word "computer" appears in a separate field, so a click request carries these two values:

```json
{"name": "left_click", "toolset_name": "computer"}
```

His loop should recognize toolset calls by `"toolset_name": "computer"` and choose the handler by `name`. It must also iterate over all such blocks, since one turn often contains several. Each call then gets its own `tool_result` in the next `user` message, echoing the same `toolset_name`.